To remove the closed Claude Science desktop app from a Windows computer while leaving the member's work in place, use a standard uninstall. The program and sandbox state go away, while the data directory and `%LOCALAPPDATA%\ClaudeScience` remain. Three routes behave this way: Windows **Settings**, the uninstall entry's `QuietUninstallString`, and the following command.

```
claude-science uninstall
```